**`claudeCode.contextUsageThreshold`**

`claudeCode.contextUsageThreshold` sets a percentage in the Claude Code VS Code extension. When context usage exceeds that percentage, the extension shows the context indicator. The default is `50`, so the indicator appears once usage goes above 50 percent. The setting requires extension v2.1.330 or later and is changed by searching VS Code's settings for its full name.